**We switched on HIPAA readiness, so Anthropic's BAA now covers our Claude Desktop sessions on Claude Platform on AWS, correct?**

No. Anthropic's BAA does not cover Claude Desktop when it runs on Claude Platform on AWS, and it does not cover it on Claude Models on Google Cloud (Anthropic managed) either. Enabling HIPAA readiness does not change that for these two providers. Keep PHI (protected health information) out of every session that uses either of them.

This matters for the Microsoft 365 connector in Claude Desktop on 3P too, because whatever Claude reads through it becomes part of the conversation and goes to your inference provider. Separately, the Anthropic-hosted remote Microsoft 365 server has not been evaluated for HIPAA compliance, so organizations following HIPAA compliance should use the local connector.